An inventory assistant in Go might stream Claude's answers while also offering a stock-count tool. Its author can leave message building and tool execution to the Claude API Go SDK, which has a beta helper that does both for every message in the exchange. That helper is the streaming tool runner, created through the beta namespace with `client.Beta.Messages.NewToolRunnerStreaming`.

```go
// tools: []anthropic.BetaTool, params: BetaMessageNewParams
runner := client.Beta.Messages.NewToolRunnerStreaming(tools, anthropic.BetaToolRunnerParams{BetaMessageNewParams: params, MaxIterations: 5})
```